One worker in a theoretical computer scientist's proof run tried a single candidate construction, found nothing and reported an obstruction. He believes in the wider approach and fears it has been written off. The "Dead ends" rule of the math-proof plugin's siege skill (`/math-proof:siege`), in force from round ESC_ROUND on, guards against this. A route is dead only by a precise statement that was REFUTED and the result file that refuted it, and the judge sub-agent records it in exactly that form. A single result file reporting an obstruction, a failed search inside one ansatz or one candidate, or a route that reaches only part of the goal closes that candidate, not the route. The judge lists such routes under the open gaps as 'set aside, not refuted', open to re-attack.